**Custom tool responses in Claude Managed Agents**

A custom tool response is the result your code returns to a session in Claude Managed Agents (beta), and it should contain only high-signal information. Return semantic, stable identifiers such as slugs or UUIDs rather than opaque internal references. Include just the fields Claude needs to determine its next step. Bloated responses waste context and make it harder for Claude to extract what matters.